To avoid running storage, Elena plans to have her MCP server return the token it receives from a photo-hosting service to the client application, which would send it back with each later call.

The Model Context Protocol (MCP) forbids this design. Her server obtains that token through URL mode elicitation, where the user is directed to an external URL outside the client. In the 2026-07-28 specification, credentials obtained this way are distinct from the credentials that the MCP client uses for the MCP server. Third-party credentials MUST NOT transit through the MCP client, and the MCP server MUST NOT transmit them to it. The client must never see them, which protects the security boundary.

Elena has to keep the photo service's token on her server, which is responsible for storing and managing it. URL mode was introduced in `2025-11-25` and may change.